A backend developer at a property-management firm relies on a third-party API that returns many more fields than his tool should pass along. He also doesn't want to assume that the response has the shape he expects.

The example server for MCP TypeScript SDK v2 in Anthropic's mcp-builder skill (anthropics/skills repository) fetches upstream data typed as `unknown` and runs it through a Zod schema. Parsing validates the data and drops fields outside the schema.

```typescript
const UserSchema = z.object({
  id: z.string(),
  name: z.string(),
  email: z.string(),
  team: z.string().optional(),
  active: z.boolean()
});

type User = z.infer<typeof UserSchema>;

const user = UserSchema.parse(raw);
```

The lookup tool calls `UserSchema.parse(raw)`, and the search tool calls `UserPageSchema.parse(raw)` for an object holding `users` and `total`. The TypeScript type `User` is derived from the schema with `z.infer`, so the shape is written once.